# Worked Example: From WACC to Price per Share

The formulas below come from the valuation reference of the initiating-coverage skill in Anthropic's financial-services repository (equity-research plugin). The company and its numbers are hypothetical.

**Cost of equity.** The reference uses CAPM: Risk-Free Rate + Beta × Equity Risk Premium. The risk-free rate is the 10-year Treasury yield, beta comes from regressing stock returns against the market or from a comparable beta, and the premium's historical average is about 5-6%. With 4%, 1.2 and 5%, the result is 10%.

**Cost of debt.** This is Risk-Free Rate + Credit Spread, taken from the current borrowing rate or implied from bonds, and adjusted for credit rating if no bonds are outstanding. A 2% spread gives 6%.

**Weighted average cost of capital.**

```
WACC = (E/V × Cost of Equity) + (D/V × Cost of Debt × (1 - Tax Rate))
```

E/V and D/V are the market values of equity and debt over total value. The target capital structure replaces the current one if they differ significantly. At 80% equity, 20% debt and 25% tax, WACC is 8.0% + 0.9% = 8.9%.

**Discounting.**

```
PV = Σ [FCFt / (1 + WACC)^t] + [Terminal Value / (1 + WACC)^n]
```

Suppose projected free cash flow has a present value of $400M and terminal value has one of $1,100M. Enterprise value is their sum, $1,500M.

**Equity value.** Subtract net debt (debt of $300M minus cash of $100M, or $200M), add $50M of non-operating assets, then subtract $30M of minority interest and $20M of preferred stock. That leaves $1,300M. Divided by 26M diluted shares outstanding, the price per share is $50.